The `expires_at` field on a Verification Portal enrollment link marks when the link stops working, about an hour after you create it. The link lets an end customer of your Claude-based platform connect their user profile to their Anthropic organization. Given the short lifetime, create it when the customer asks for it, for example when they click a button in your product. Avoid generating it early and putting it in an email they might open later.